`default_config` appears on the `agent_toolset_20260401` entry when Claude Managed Agents (beta) returns a newly created agent. It shows the toolset's default permission policy, `always_allow`, which applies unless you configure a policy:

```json
{
  "type": "agent_toolset_20260401",
  "default_config": {
    "permission_policy": { "type": "always_allow" }
  }
}
```

The toolset is the pre-built one that lets an agent write code, read files, search the web, and more.